**Q: I'm designing the database schema for stored Claude conversations. What do I need to save from the reasoning part of each response?**

Save the blocks whole. Claude's thinking comes back in two block types, `thinking` and `redacted_thinking`, and both must return unchanged when you resend an assistant turn. Handling them involves four things: summaries, signatures, streaming, and sending them back.

The signature is where storage often goes wrong. If it is truncated, altered, or empty, the Claude API answers with a 400 `invalid_request_error`:

```text
messages.{i}.content.{j}: Invalid `signature` in `thinking` block
```

Store the entire signature. When streaming, build the message with the SDK's helper so that the `signature_delta` event is kept. A block with a signature and no text is still valid. You can't write a thinking block by hand, so a lost signature can't be rebuilt from the text.